In the run history of a Claude Managed Agents (beta) scheduled deployment, `session_rate_limited_error` marks a trigger whose session creation was rate-limited. The deployment run, which is the record of that attempt, is written immediately and the attempt is not retried. The cron schedule tries again at its next scheduled occurrence. This error concerns only the creation of the session. Once a session exists, rate limits on the underlying API calls within it are handled by the session itself.